A hand-written PHP process at an event-badge printing firm runs every reprint request the moment the agent asks for it. The developer built it himself because the ready-made worker class isn't offered in his language, and he wants to know what his version may be skipping.

In a Claude Managed Agents (beta) self-hosted sandbox, the reprint function is a custom tool: the agent emits `agent.custom_tool_use`, and your code answers with `user.custom_tool_result`. Each custom tool call has a permission outcome. In certain SDK versions, the SDK worker acts on that outcome, so the behavior depends on the version installed. A worker you write yourself should do the same, acting on each call's permission outcome.

For reference, the SDK worker class, `EnvironmentWorker`, exists only in the Python, TypeScript and Go SDKs.